If Security posture results for the same organization cannot be produced run after run, one report to Anthropic support is the right step. Before that, the Compliance API client waits for `retry-after` and tries again. Plain temporary failures are handled differently, with exponential backoff; these are a 504 `timeout_error` or a 503 that has no `error_code`. The case that may need support is a 503 `overloaded_error` whose `error.details.error_code` is `posture_evaluation_failed`.